**`/chat/users/{userId}/messages` in the Zoom Team Chat API**

The path `/chat/users/{userId}/messages` carries two operations in the Zoom Team Chat API, and the HTTP method decides which one runs. POST sends a chat message under the operation ID `sendaChatMessage`. GET lists the user's chat messages under the operation ID `getChatMessages`. Both belong to the Chat Messages tag in the `team-chat.md` inventory of the Zoom plugin in anthropics/knowledge-work-plugins.

```
POST https://api.zoom.us/v2/chat/users/{userId}/messages
GET  https://api.zoom.us/v2/chat/users/{userId}/messages
```